**Q: Am I correct that Anthropic's clinical-trial-protocol skill brings in GDPR only when a trial has an EU connection?**

Correct: the skill, in the anthropics/healthcare repository, calls for General Data Protection Regulation (GDPR) compliance if the trial has EU participants or sites. Protocol Section 10.3 then includes:

- A Data Processing Agreement between the sponsor and the sites.
- Participant rights of access, rectification, erasure (the right to be forgotten), data portability and restriction of processing.
- A legal basis for processing, namely participant consent and legal obligations (regulatory requirements).
- A specified retention period, which the skill gives per ICH-GCP as a minimum of 2 years after last approval, or longer per regulations.
- A Data Protection Officer, appointed if required.